**I've registered an issuer and a service account for Workload Identity Federation. What actually connects the two?**

A federation rule connects them. In Claude Platform's Workload Identity Federation (WIF), a federation issuer (`fdis_...`) registers an OIDC identity provider with your organization, and a service account (`svac_...`) is the non-human identity that a federated token acts as. The federation rule, whose ID starts with `fdrl_`, binds one to the other.

Each rule carries match conditions. When a JWT from the rule's issuer satisfies those conditions, it can mint a token that acts as the rule's target, which is the service account you named. The issuer says where the JWT comes from, the match conditions say which JWTs qualify, and the target says whose identity the minted token takes on.